`narrative`, a field of the optional `summary` object in hillclimb v2 `state.json`, is the running executive summary of an eval on Claude Platform. A model authors it as a markdown string. The text does not stay fixed during the run: it is rewritten after every round, and it is finalized as a 4-part summary.

```ts
summary?: {
  narrative?: string,   // markdown
}
```